**Q: If a tool is annotated as read-only, can my client treat that as a security guarantee and skip its own checks?**

No. In the TypeScript Agent SDK, the annotations you pass to `tool()` through `extras.annotations` are optional hints, and clients should not rely on them for security decisions. A `readOnlyHint` of `true` describes the tool's behavior as a hint only.

The type is `ToolAnnotations`, defined in `@modelcontextprotocol/sdk/types.js`. It has five fields, all optional: `title`, `readOnlyHint`, `destructiveHint`, `idempotentHint` and `openWorldHint`. They go inside the fifth argument of `tool()`, for example `{ annotations: { readOnlyHint: true, openWorldHint: true } }`, and they give MCP clients behavioral information about the tool.